A support engineer reading logs from a meeting-analytics service notices short letter codes inside the streaming server addresses and wants to know where in the world each stream is coming from.

Zoom RTMS server URLs contain region codes. The RTMS guide in the partner-built Zoom plugin (anthropics/knowledge-work-plugins) lists five: `sjc` is San Jose, California; `iad` is Washington DC; `sin` is Singapore; `fra` is Frankfurt, Germany; and `syd` is Sydney, Australia. Its example address is `wss://rtms-sjc1.zoom.us/...`, where the `sjc` in the hostname points to San Jose. He can find such URLs in two places: the signaling address comes from `server_urls` in the webhook payload, and the media address from `media_server.server_urls.all` in the signaling handshake response. The guide suggests using the region to route production traffic to workers in the same region for lower latency.